**Q: Total beginner here. I cloned claude-quickstarts and want to work on the demo where Claude controls a desktop. How do I get the environment ready and build the container image?**

That project is the Computer-Use Demo, an environment and set of tools that Claude can use to control a desktop computer. The repository's CLAUDE.md development guide gives one command for each step. Set up the environment with the setup script:

```bash
./setup.sh
```

Build the Docker image with:

```bash
docker build . -t computer-use-demo:local
```

The build tags the image as `computer-use-demo:local`, which is the name that the guide's `docker run` command uses when it starts the container.